**Can Claude Tag SSH into a server or talk straight to our database port?**

Not when sessions run in an Anthropic-hosted environment. There, Agent Proxy, the component that carries Claude's requests out to your services, handles only HTTP and HTTPS. If the sole way into a service is some other protocol, with SSH and a database's native wire protocol as two examples, you can't connect it to Claude Tag. The workaround is to place an HTTP API in front of the server or database and connect that API. It must accept traffic from the internet, which you may limit with an IP allowlist containing Anthropic's outbound addresses.